**A teammate says fallback credit is a Fable-only feature. True?**

*We mix Mythos, Opus and Sonnet too, and I'd like to know what's covered.*

Your teammate is mistaken. Fallback credit, a beta enabled with the header `fallback-credit-2026-07-01`, supports ten Claude models across four families:

- Fable: `claude-fable-5`, `claude-fable-5-1`, `claude-fable-5-2`
- Mythos: `claude-mythos-5-1`, `claude-mythos-5-2`
- Opus: `claude-opus-5`, `claude-opus-5-5`, `claude-opus-5-6`
- Sonnet: `claude-sonnet-5-5`, `claude-sonnet-5-6`

Appearing on this list doesn't make a model a valid retry target for every token. The retry must use a permitted fallback model for the particular refusal, or the API rejects the token as not valid for that model.